**A Glossary of Techniques Shown in Claude Quickstarts**

Each entry names a technique and the project in Anthropic's Claude Quickstarts repository that demonstrates it.

**AG-UI bridge.** Managed Agents with CopilotKit and AG-UI, a personal finance assistant chat app built on a Claude Managed Agent, connects a managed-agent session to the AG-UI protocol. Event deltas let it stream replies token by token.

**CDP driver.** The Browser Toolset Quickstart includes a small driver that operates one Chromium tab over the Chrome DevTools Protocol. It is the minimal example of `browser_toolset_20260801`, written in Python and TypeScript, and it is not production code.

**Cost and reliability patterns.** Computer Use Best Practices collects common patterns for computer-use agents: explicit tool definitions, correct image sizing and pruning, prompt caching, server-side compaction, batched tool calls, a sandboxed shell and trajectory recording. It pairs with Anthropic's guide at claude.com/blog/best-practices-for-computer-and-browser-use-with-claude.

**Generative UI.** In the CopilotKit app, agent tool calls appear in the chat as interactive components.

**Model-free exercise script.** Alongside the script that runs its driver with the tool runner, the Browser Toolset Quickstart provides one that exercises the driver without a model.

**Review in steps.** The Pull Request Review Crew, built on the Claude Agent SDK, separates code review into find, prove, fix and review, giving the steps their own agents and prompts.

**Test-gated findings.** In that same crew, plain code decides what stands. A finding counts only with a failing test that the crew's code runs, and a fix has to pass that test.